**Sonnet executor plus advisor nudge: worth it?**

Don't expect a better pass rate from it. The nudge is a reminder, sent as a user message, telling the executor (the model doing the work) to consult the advisor model through the beta advisor tool in the Claude Messages API. In Anthropic's testing, Sonnet executors did respond to it: 74 percent of attempts nudged at turn 2 called the advisor immediately. Task pass rates, however, didn't measurably change.

Nudging a Sonnet executor is still an option, provided you time it carefully. Measure the turn at which your executor first calls the advisor with no reminder. If it already calls reliably, typically from turn N, send the nudge for a turn later than N, so an early call doesn't displace a better-timed one.